To see what changed between drafts of a document while working in Claude, a user can upload at least two versions and ask Claude for a comparison. The result is a redline showing the changes and a link that opens it for review in the Litera viewer. This feature belongs to the Litera connector for Claude, and running it calls for either a Practice of Law Pro or an Advanced license.